**Q: I edited `public_url` in `gateway.yaml` for Claude apps gateway on ECS Fargate. Restarting the service should pick it up, yes?**

A restart alone won't do it, because on ECS the build copies `gateway.yaml` into the image at `/etc/claude/gateway.yaml`. After changing `public_url`, the gateway's hostname setting, take three steps:

1. Rebuild the image and push it under a new tag.
2. Register a new task definition revision.
3. Redeploy.

The worked AWS example, which is customer-managed and not a supported production deployment, creates its Amazon ECR repository with immutable tags, so an existing tag can't be re-pointed at the rebuilt image. After putting the new tag in the task definition file, register it:

```bash
aws ecs register-task-definition --cli-input-json file://claude-gateway-task.json
```

The OAuth client's authorized redirect URI should be `<public_url>/oauth/callback` for the new hostname.